After a farm weather briefing service switched from Claude Opus 4.7 to Claude Opus 5, its Go tests flagged an unexpected extra block ahead of the forecast text. Nothing else in the request had changed, and the `Thinking` field of `anthropic.MessageNewParams` had never been set.

The two models treat an unset field differently. On Opus 4.7 and Opus 4.8 it meant no thinking. On Claude Opus 5, thinking is on by default: leaving `Thinking` unset in the Anthropic Go SDK runs adaptive thinking, where Claude decides when and how much to reason. Sending the adaptive union explicitly is equivalent. The extra item is a `ThinkingBlock`, which precedes the `TextBlock`.

The service can select `anthropic.TextBlock` with a type switch on `block.AsAny()`. To restore the earlier behavior, it can disable thinking, which Opus 5 accepts only at effort `high` or lower:

```go
Thinking: anthropic.ThinkingConfigParamUnion{OfDisabled: &anthropic.ThinkingConfigDisabledParam{}},
```